**Reporting on two subsidiaries out of twelve**

Greta administers Claude for a holding company whose subsidiaries are child organizations under one parent, and the board wants token usage for just two of them. The `organization_ids[]` filter on the Claude API's beta endpoint `GET /v1/organizations/analytics/usage` narrows the parent's report to chosen children, by organization UUID or `org_` ID, up to 100. Adding `group_by[]=organization_id` gives per-organization values (the IDs here are placeholders):

```
GET /v1/organizations/analytics/usage?starting_at=2026-03-01T00:00:00Z&organization_ids[]=org_...&organization_ids[]=org_...&group_by[]=organization_id
```

The filter requires an API key created at the parent organization level, and the endpoint itself needs the `read:analytics` scope or an Admin API key. An ID that isn't one of the parent's child organizations matches nothing. Child organizations with HIPAA readiness enabled are left out of the report, and naming one returns a 400 error.